# Five wrong assumptions about Inference hooks servers

Each claim below sounds reasonable to someone building an AI security server, the HTTPS service that Anthropic calls for allow or deny verdicts under Inference hooks. The feature is limited to Claude Enterprise organizations.

**"Anthropic appends a standard route to my base URL."** It appends nothing. The entire configured URL is the endpoint, so the path is yours to pick. That URL has to be the final destination, and the server must answer without redirects.

**"An IPv6-only host is fine."** The host needs an IPv4 address, and Anthropic uses that address even if IPv6 addresses exist too. URLs with `localhost` or an IPv6 address as the host are refused.

**"I will always see prompt, tool call, and file events."** Three events exist, distinguished by a top-level `type` of `"prompt"`, `"tool_call"`, or `"file"`, but an organization can receive some and not others. Write the server so that it neither expects every kind nor breaks on an unrecognized `type`.

**"`session_id` has a structure I can use."** In a prompt frame it is an opaque conversation identifier, a string or null, and it is not to be parsed. For Claude Code it is only a best-effort identifier that the client asserts.

**"`metadata` is always `{}`, so my schema can demand that."** The field is a reserved extension map of string keys to string values, sent empty today. Require nothing from it. The server should keep working when the field is missing, when it is present, and when keys show up in it.